**Our admin set the Inference hooks verdict timeout, and I figured that one number governs everything, uploads too. But big files seem to time out on a different schedule. What gives?**

Uploads don't use that number. In Claude Enterprise Inference hooks, a file frame (the request Anthropic sends your AI security server when file checks are on) has a separate setting named **File verdict timeout (ms)**. It accepts the same range as the regular verdict timeout, 1 to 10,000ms, but it defaults to 10,000ms, whereas prompts and tool calls default to 5,000ms.

That file budget also includes the time spent transmitting the frame to your server. So a large frame traveling over a slow link can run out the clock, regardless of how quick your scanner is.